A recruiting agency keeps only the ID number of each Zoom interview. Amara, its developer, needs to turn that number into the interview's full information so recruiters can see it in their tool.

The meeting-details-with-events guide in the partner-built Zoom plugin for Claude, from the anthropics/knowledge-work-plugins repository, retrieves a meeting with a GET request to `https://api.zoom.us/v2/meetings/{meetingId}`. The request must carry a valid OAuth access token in an `Authorization: Bearer` header. The guide's sample function, `getMeetingDetails(meetingId, accessToken)`, makes the call with the axios HTTP library:

```javascript
const response = await axios.get(
  `https://api.zoom.us/v2/meetings/${meetingId}`,
  {
    headers: {
      'Authorization': `Bearer ${accessToken}`
    }
  }
);

const meeting = response.data;
```

Amara passes in the stored ID and her token, as in the guide's usage line `await getMeetingDetails('123456789', accessToken)`, and reads the meeting from the result.